**Which terminal decides what a link click does**

What a modifier-click does in fullscreen Claude Code depends on the terminal. Inside xterm.js-based terminals such as the one built into VS Code, the terminal's link handler takes the click instead of Claude Code, and the gesture is unchanged: `Cmd` on macOS, `Ctrl` on Linux and Windows. On a Mac running Warp or Ghostty, holding `Cmd` and clicking a file path displays it next to the conversation whenever Claude Code is able to show it there. Fullscreen rendering is a research preview of the Claude Code CLI.